**Annotated listing: the recommended agent toolset, key by key**

The JSON below belongs in the `tools` array of an agent in Claude Managed Agents. It puts the built-in tools under server evaluation and disables both web tools.

```json
{
  "type": "agent_toolset_20260401",
  "default_config": { "enabled": true, "permission_policy": { "type": "auto" } },
  "configs": [
    { "name": "web_fetch", "enabled": false },
    { "name": "web_search", "enabled": false }
  ]
}
```

**`type` (top level).** No other field of the toolset is required. An entry holding only this key is valid and enables all eight built-in tools.

**`default_config`.** Optional. Its two settings, `enabled` and `permission_policy`, are applied to every tool in the toolset.

**`{ "type": "auto" }`.** This value asks the server to evaluate each call and run it, deny it or pause it for approval. Delete it and the toolset falls back to `always_allow`, under which the built-in tools execute with no approval. Being recommended does not make `auto` the default; it has to be written.

**`configs`.** Optional. Each entry overrides the defaults for one tool. The two shown switch tools off, but an entry can change a policy instead: `{ "name": "bash", "permission_policy": { "type": "always_ask" } }` makes shell commands wait for the client.

**`name`.** It identifies which built-in tool the entry targets.

**The absent `type` inside each entry.** An entry also has a `type`, always the same value as `name`. A request may omit it, as this one does, because the server infers it. Responses always carry it, so the entry that comes back holds a key that the request did not send.

The `web_search` and `web_fetch` entries accept web settings as well, such as `allowed_domains`, for jobs that need one of them turned on.